**Q: We're on Claude Enterprise with zero data retention. Why don't our skill uploads get security-scanned?**

Zero data retention (ZDR) is one of three configurations that skill and plugin scanning doesn't apply to. The other two are customer-managed encryption keys (CMEK) and HIPAA configurations. Scanning is the feature that checks third-party skills and plugins for malicious content at upload or edit, and an organization using any of these setups installs skills and plugins in the usual way, without the added scan. Since nothing is checking uploads this way for you, install skills and plugins only from sources you trust.